**Q: Doesn't marketing-monday just drop a markdown file unless I ask for something else?**

It is specifically told never to default to a markdown file. Besides the one-page chat version, the marketing-monday skill in Anthropic's Small Business plugin delivers the merged growth brief according to the owner's stored preference. Claude checks the `Output preference` value in the `## Business context` block, following a shared style rule kept in the plugin's `shared/artifact-style.md`. A markdown file is what an md preference produces. When the stored preference is "Best for skill," marketing-monday uses the visual artifact, an HTML page in the house style, and the skill explains the choice by saying that "a weekly brief is scanned, not filed."